**Adding instructions without losing Claude Code's default prompt**

An agent that explores files benefits from knowing where it is, and Claude Code's default system prompt already tells it the working directory. A developer who wants to add project rules can keep that default and attach extra text to it. The Claude Cookbook vulnerability detection agent does so with an engagement context, a block describing the scope of the security assessment. The Python Claude Agent SDK offers this through a dictionary value for `system_prompt` that selects the `claude_code` preset:

```python
system_prompt={"type": "preset", "preset": "claude_code", "append": ENGAGEMENT_CONTEXT}
```